**Toggl Time Tracker: a briefing on the Claude marketplace plugin**

Toggl Time Tracker is a plugin listed in the Claude marketplace. Its listing summarises the plugin in one line: "Track time and pull reports from Toggl Track — start/stop timers, log hours, weekly summaries." Every one of those jobs works against Toggl Track, and they fall into two groups. The first group records time, either by starting and stopping a timer or by logging hours. The second group reads time back, through reports and weekly summaries.

The plugin's contents are short. It includes one skill, named "toggl". That skill's description repeats the purpose of tracking time and pulling reports from Toggl Track, then names the occasions when it should be used: whenever the user wants to start a timer, stop a timer, log time, check what's running or see time reports.

On the question of who made it, the marketplace shows the developer tier "Verified" for Toggl Time Tracker. Verified plugins come from developers whose identity Anthropic has verified, so the label is a statement about the developer's identity. The listing also carries an "Add to Claude" link for adding the plugin.